**Reaching a shared folder with `../`**

*Monorepo here. My packager adds entries like `../shared/style@v2.md` to the plugin. Any chance that passes?*

That path breaks two Claude Enterprise Plugins API upload rules. Paths must be relative and contain no `..`, and `@` is outside the allowed set of letters, digits, spaces and `_ . - / ( ) ,`. Copy the file into the plugin as something like `shared/style-v2.md`.

While you are changing the packager, have it enforce the other path rules. Nothing may sit under a top-level `bin/` directory, so executables go in another directory. Two paths cannot differ only in letter case, Unicode normalization, or trailing dots and spaces, which is why `Read.md` and `read.md` cannot both be uploaded.